Furniture shoppers can preview items in a room planner, whose developer is adding classes named `Get3DModel`, `ExportCSV` and `Mp3Convert` for Claude to call. Before writing test assertions, she needs to predict the names that Claude's calls will carry.

The Anthropic Java SDK derives a tool name from the simple class name, lowercases it, and inserts an underscore before an uppercase letter in two cases only. The first is when the letter follows a lowercase one. The second is when it sits after an uppercase letter and before a lowercase one. Every other position gets nothing, including an uppercase letter after a digit.

Applying the rule, `ExportCSV` yields `export_csv`, since only the `C` follows a lowercase letter. `Mp3Convert` yields `mp3convert`, because its `C` follows a digit. `Get3DModel` yields `get3d_model`: the `D` gets none, while the `M` matches the second case. `@JsonTypeName` overrides the derived name.